**Q: Verification Portal: when would my platform send somebody there?**

Send a link to the Verification Portal when one of your end customers wants to use an Anthropic program through your platform. An end customer is someone who uses Claude through your product or platform, such as a developer who buys API access through your gateway. The Cyber Verification Program is one example of such a program. If that developer asks to use it through your service, the Verification Portal link is what you give them. Sending the link is one of the tasks connected with Claude API user profiles, the feature that lets Anthropic tell each end customer's traffic apart from the rest of your organization's traffic.